**I'm writing an on-call runbook for failed requests on our Claude Enterprise MCP tunnel. What sequence of checks belongs in it?**

Have responders read the last 15 minutes of the `tunnel-client` and `mcp-proxy` logs, then check three points of failure in this order:

1. The tunnel client's connection to Anthropic.
2. The TLS handshake between Anthropic and the proxy.
3. The proxy's routing to your MCP server.

Add a fallback branch for the case where neither log contains anything about the request. Responders then do the organization, certificate, and route checks, the same ones used when adding the connector fails or no tools appear. If your tunnel is a research preview tunnel, note that the sequence applies only on release 3.0.0 or later.